**Q: Someone told me an Anthropic engineer won't merge Claude's code until he passes a quiz on it. True?**

A: Yes. Thariq Shihipar, a member of technical staff at Anthropic, describes the habit in his July 6, 2026 field guide to Claude Fable 5: "I only merge after I pass the quiz perfectly." His reasoning is that Claude might have accomplished much more in a long working session than he realized. Reading the code diffs gives him only a light understanding of what happened, since much of the behavior depends on existing code paths. So he has Claude give him plenty of context about the change and then quiz him on it.